`tests/_alias_httpx.py` is an early pytest plugin for projects that use `respx` or `pytest-httpx` with the Anthropic Python SDK v1. It calls `httpx2.alias_httpx()`, which makes `import httpx` resolve to `httpx2`, the library that v1 uses for HTTP. The `-p` option in `pyproject.toml` loads the plugin before the mocking libraries and the test modules are imported, which is the least intrusive way to get the order right.

```python
# tests/_alias_httpx.py
import httpx2

httpx2.alias_httpx()
```

```toml
# pyproject.toml
[tool.pytest.ini_options]
addopts = "-p tests._alias_httpx"
pythonpath = ["."]
```